# How to add a flow to a commerce agent: the first three steps

These steps follow `/add-commerce-flow`, a command in the commerce-builder Claude Code plugin (repository anthropics/commerce-agents) that adds one shopping or merchant flow to an existing agent.

**1. Locate the pieces.** Find the reference repository `anthropics/commerce-agents`, whether it is the current repo, a local clone or a fresh clone. Then find the agent's skills directory, backend and config; a project made by `/scaffold-commerce-agent` has all three. With no agent to extend, Claude is told to stop and point the user to that scaffold command.

Next, read the `## Commerce agent decision record` section of the project's `CLAUDE.md`. It records the role, the renderer modes, which backend methods are stubs and the v1 index. For a merchant agent it adds the approval surface and the `require_host_approval` value. Only what the new flow changes needs confirming, but the user restates the approval entries before any `stage_*` tool is wired.

**2. Copy the skill.** Take `shopping-agent/skills/<flow>/` or `merchant-agent/skills/<flow>/` from the reference and place it, unchanged, in the project's skills directory, because the loader reads `skills/<flow>/SKILL.md`. In a scaffolded project the flow may be parked under `skills/_staged/<flow>/`, where the loader does not look; move it up one level. Indexing the flow changes the static prompt.

**3. Wire the tools.** A Python project imports the registry and executor, so the work is implementing the backend methods behind the flow's tools. A ported project also ports the tool contracts from `shopping-agent/core/shopping_agent/tools/registry.py` or `merchant-agent/core/merchant_agent/tools/registry.py`, along with the handlers in the role's `executor.py`. Where a method's system is missing, write a typed stub, so that the flow runs against stubs first.